**Do we have to remove the old Claude app from Slack before we start using Claude Tag?**

No. The earlier Claude in Slack and Claude Tag are two versions of one `@Claude` Slack app, so there is no second app to add and nothing to uninstall. Your existing app and the `@Claude` handle stay in place, and no data migrates. The admin settings call the earlier version Legacy and call Claude Tag New.

One app-side step can come up. If your earlier install predates a permission Claude now uses, `@Claude connect` tells you when you pair the workspace. A Slack admin then clicks the install link in that reply and approves the consent screen, which installs over the existing app.